**One sentence that covers the edit, the branch and the push**

"Fix the type error in src/utils.ts, commit it to a new branch, and push it." That sentence is a complete GitHub instruction for an agent in Claude Managed Agents, given a session with the repository mounted and the GitHub MCP server declared on the agent. The Python SDK carries it to the session in a text block:

```python
instruction = "Fix the type error in src/utils.ts, commit it to a new branch, and push it."

client.beta.sessions.events.send(
    session.id,
    events=[{"type": "user.message", "content": [{"type": "text", "text": instruction}]}],
)
```

The event type wrapping the request is `user.message`. This capability is in beta.